A user who suspects that the SpecSheriff tools have stopped checking a repository has a skill to turn to in the SpecSheriff plugin, which is listed in the Claude marketplace. That suspicion is one of the cases for which the skill is intended. It examines how the repository is set up for SpecSheriff and reviews, with the user, the instruction files written for agents. Its name is spec-doctor.